Yuki's CRM agent needs to learn when the server starts offering new kinds of things to watch. She is also puzzled that new-lead alerts never appear on the general notification stream that her client already keeps open.

Both points follow from the design of the Model Context Protocol Events extension. In SEP-3415 (created 2026-10-05, Final), `notifications/events/list_changed` is the only Events notification that rides on `subscriptions/listen`. It can do so because it has no per-subscription state.

Pushed event occurrences are different. Each push subscription has its own arguments, cursor and termination error, so it gets a dedicated `events/stream` request. Yuki handles `notifications/events/list_changed` on `subscriptions/listen` and reads the event types with `events/list`. For the lead alerts she opens an `events/stream`, or uses poll or webhook if the event type offers those modes.